**How best to inspect the TRES Finance inventory queue**

For a look at the queue of inventory lots, the tres-cost-basis skill in the TRES Finance plugin for Claude Code recommends either the TRES dashboard or an exported report, namely COST_BASIS_STACK_PER_ACCOUNT or COST_BASIS_STACK_PER_ASSET. A field for this data does exist, but its output consists of large JSON blobs, and the skill counts raw queue viewing among its limitations. That field is found on `FifoCostBasisQuery` and is called `assetRunningQueueFifo`.